Suppose an agent on Claude Platform has 50 tool schemas and loading them all at the start fills too much of the context window. The developer can let Claude find tools as it needs them: each definition is flagged with `defer_loading: true`, and a tool search tool is added so that Claude can look them up. Definitions stay out of context until asked for. This feature is called tool search.